A gym chain's member-help bot recently went from Claude Sonnet 4.6 to Claude Sonnet 5. Answers are good and members are not complaining, so the developer doubts that revisiting the old prompt is worth an afternoon. The monthly bill is the only concern.

A prompt audit, a check for text written for a different model, addresses that concern. In Anthropic's support-desk evaluation of the move from Claude Sonnet 4.6 to Claude Sonnet 5, the audit cut the cost per ticket at the same accuracy. The measured benefit on that migration was savings, with answer quality held level.

To try it, the developer opens the project in Claude Code and runs `/claude-api prompt-audit`, a command in the Claude API skill. It reads the prompts and request code and proposes its edits as a diff to review.